**The create request of a message thread**

A create request opens a message thread (beta) on the Claude Messages API. It is the first request exactly as it would be written with no thread, containing the full `messages`, `system` and `tools`, with one field added:

```json
"thread": {"type": "create"}
```

The API then stores the conversation, Claude's reply included, under the `id` of the response. Like every request of a thread, it needs the beta header `message-threads-2026-08-12`.